**Removing a session from view while keeping its data**

Users may want a conversation gone from their sidebar, yet deleting its transcript file discards the data. A recoverable alternative for Python apps on the Claude Agent SDK, v0.1.51 or newer, is to mark the session and filter marked sessions out in your own list code. The common way to mark it is `tag_session(session_id, "__hidden", directory=...)`.

```python
from claude_agent_sdk import SDKSessionInfo, list_sessions

def visible_sessions(directory: str, tag_filter: str | None = None) -> list[SDKSessionInfo]:
    results = []
    for s in list_sessions(directory=directory):
        if s.tag == "__hidden":
            continue
        if tag_filter is not None and s.tag != tag_filter:
            continue
        results.append(s)
    return results
```